Claude Models on Google Cloud (Anthropic managed) creates a new Anthropic organization for your Google Cloud project during account setup. This offering is the Claude API, run by Anthropic and reached through that project. The new organization is separate from any Anthropic organization that your company already has, and a Claude Enterprise organization is no exception to that rule.